**`profile_grant_failed` and related install errors in srt on Windows**

`profile_grant_failed` is thrown by the Windows (alpha) install of Anthropic Sandbox Runtime (srt) when the grant making profile directories readable fails or times out. The sandbox account and network filters are installed and the grant is recorded as incomplete. The next `initialize()`, another install or `grantWindowsProfileRead()` finishes it; `forgetWindowsProfileRead()` stops it. Two other errors mean the grant was never attempted: `profile_grant_blocked_by_session` when sandbox sessions or commands are running, and `profile_operation_in_progress` when another profile operation is. In those cases the account and filters are installed, nothing was written, and any earlier grant stays current.